**Tool search tool = another name for web search?**

*Saw both listed for Claude Platform and assumed one was a duplicate.*

No, they look for different things. The tool search tool lets Claude discover tools and load them on demand, so what it finds is a tool that Claude can then use. The web search tool searches the web and lets Claude cite the results.

Take an assistant built on the Claude API that has tools for calendars, invoices, and support tickets. When a user asks about an overdue invoice, tool search is the feature for discovering the invoice tool and loading it at the moment it is needed. When a user asks about today's headlines, web search is the feature to reach for.